The site claude.ai/design was the standalone home of Claude Design, Anthropic's product in which a user describes a visual and Claude builds a first version. That standalone site closed on December 14, 2026. Claude Design itself continues in an integrated form and can be used in any conversation with Claude, including in Claude Code and the Artifacts tab.